# How to make the switch to your organization mandatory in Claude Desktop

Use this procedure when your organization runs the Enterprise Admin Console and members who also belong to an organization without the console keep dismissing the **Switch and restart** prompt with **Not now**.

1. Open **Organization settings > Desktop 3P > Connection**.
2. Find the **Desktop sign-in** group.
3. Turn on **Require this organization in Claude Desktop**.

**What changes for users**

- The **Not now** button disappears. The next time Claude Desktop starts, or the next time the user signs in, the prompt appears and the user has no way to dismiss it.
- Browsers are not affected.
- While a user is in your organization, the account menu shows another organization only when that organization has turned on the same switch.

**Exception for managed devices**

A managed profile is configuration deployed through device management. If a device's profile sets an inference provider or bootstrap keys, Claude Desktop shows no prompt while it is open on that profile's configuration, even with the switch on.

**A neighboring control you might not see**

The same **Desktop sign-in** group can hold a separate switch, **Block other accounts after a member signs in**, along with an **Allowed organizations** row. The console displays these two only for organizations that have turned the switch on at some point or already have a saved list. Without them, restrict sign-in through device management with the `forceLoginOrgUUID` key, or through tenant restrictions on your network.

If the block is on and the app is running on your configuration, the menu rule tightens. Another organization then needs to be allowed under the block and also have **Require this organization in Claude Desktop** on before it is listed.